Who sent a Zoom Meeting SDK chat message, what it says and what type it is can all be read from one object. The sender comes from `GetSenderUserId()`, an unsigned int, and `GetSenderDisplayName()`. The text comes from `GetContent()`, and `GetChatMessageType()` supplies an `SDKChatMessageType`. These getters belong to `IChatMsgInfo`. The Zoom plugin's Windows example uses two of them to print a message held in `chatMsg`:

```cpp
const zchar_t* senderName = chatMsg->GetSenderDisplayName();
const zchar_t* msgContent = chatMsg->GetContent();
std::wcout << L"[Chat] " << senderName << L": " << msgContent << std::endl;
```